While assembling a reading list for a workshop, a university teaching assistant notices that one Anthropic example has left the repository where the notebook tutorials are kept. He wonders whether it was dropped, and how he should tell students where to look for each kind of example.

It was relocated because of its format. The Managed Agents MCP server, an example for Claude Managed Agents (Anthropic's hosted runtime for stateful, tool-using agents), is a runnable app rather than a notebook. Anthropic's stated rule is that runnable apps belong in anthropics/claude-quickstarts, while anthropics/claude-cookbooks keeps the notebook demos.

For his list, that means notebooks such as `data_analyst_agent.ipynb` and `slack_data_bot.ipynb` are found in claude-cookbooks under `managed_agents`, and the MCP server app is found in claude-quickstarts under `managed-agents/mcp-server-typescript`.